**Q: Half our team works in Word and Excel in the browser. Microsoft sign-in for the Claude add-in covers them too, doesn't it?**

Don't count on it. Microsoft sign-in for Claude for Microsoft 365, which connects to Foundry or a gateway with the work account in Office, is available only where Office itself signs in for the add-in. You shouldn't rely on it in Excel, PowerPoint, or Word on the web, or in Office versions that don't support nested app authentication.

Where it's unavailable, members enter a gateway token or Foundry key in the connection form, and that credential doesn't renew. If your gateway or Foundry resource takes only Microsoft Entra tokens, those members have no lasting way to connect.